# Troubleshooting: `@Claude` doesn't answer in Slack after the move to Claude Tag

Claude Tag replaced the earlier Claude in Slack app, which is retired and appears as **Legacy (disabled)** in the **Claude Tag version** setting. Match the symptom to narrow the cause.

**A mention in one channel gets a notice or no reply.** In a workspace paired with your Claude organization, this happens when the channel is still set to **Legacy (disabled)**. Open the channel's page under **Claude's access > Channels** in the Claude Tag admin settings and set **Claude Tag version** to **New** on its **Advanced** tab. If the channel inherits the setting, make that change on the **Advanced** tab of its workspace's page instead.

**Claude says the workspace isn't set up for Claude Tag.** People who mention or message `@Claude` get this reply in a workspace that no Claude organization has paired. An admin needs to pair it.

**Claude is silent in every workspace on Enterprise Grid.** An earlier install on Slack Enterprise Grid can lose its connection and stop responding everywhere. The remedy is a reinstall that refreshes the app without uninstalling it. Afterwards, send `@Claude connect` again in a channel of the workspace and pair the workspace using the new code.

**A bundle has no effect in a channel.** A bundle is where an admin adds things such as a repository for the channels it applies to, and bundles apply only where the New version answers. Every workspace and every channel has two controls on its page: an enable switch and the **Claude Tag version** setting. Check both for the place where Claude isn't behaving as expected.